**Bug hunt: four faulty notes about Managed Agents memory calls**

A developer drafted these notes on memory stores, the beta feature that gives Claude Managed Agents persistent memory across sessions. Each note contains one error, and the correction follows it.

**Note 1:** "Go reads a memory with `Retrieve()`."
Go uses `client.Beta.MemoryStores.Memories.Get()`, and `client.Beta.MemoryStores.Memories.Retrieve()` is C#. TypeScript calls `client.beta.memoryStores.memories.retrieve()`, Java calls `client.beta().memoryStores().memories().retrieve()`, PHP calls `$client->beta->memoryStores->memories->retrieve()`, and the CLI command is `ant beta:memory-stores:memories retrieve`.

**Note 2:** "Go and C# share the create method."
The method they share is `client.Beta.MemoryStores.Memories.Update()`, along with the field names `Path` and `Content`. Creation is `client.Beta.MemoryStores.Memories.New()` in Go and `client.Beta.MemoryStores.Memories.Create()` in C#. Python and Ruby use `client.beta.memory_stores.memories.create()`, and Rust uses `client.beta().memory_stores().memories().create()`.

**Note 3:** "Pass the hash string directly as `precondition`."
The argument is an object with a `type` of `"content_sha256"` and a `content_sha256` value from the memory object. In Python, with `mem` as the memory and `store` as its store:

```python
client.beta.memory_stores.memories.update(
    memory_id=mem.id,
    memory_store_id=store.id,
    content="CORRECTED: Always use 2-space indentation.",
    precondition={"type": "content_sha256", "content_sha256": mem.content_sha256},
)
```

**Note 4:** "After a hash mismatch, resend the update without the precondition."
The precondition exists to avoid overwriting a concurrent write. The update applies only while the stored content hash equals the one you read, so a mismatch means that the content has changed since then. Dropping the check risks overwriting that change. Re-read the memory and retry against the fresh state.